The ip-legal plugin's `cold-start-interview` skill, in Anthropic's claude-for-legal repository, handles a solo or small firm without a hierarchy by telling Claude to skip or reframe the internal approval chain. Rather than asking "who signs off on a C&D" (a cease-and-desist letter), Claude is to ask "when do you call in outside counsel or a colleague for a second opinion." In this setting approvals map to "consult," not "route for approval," and the approval table lists consult triggers in place of internal approval levels.